End customers that Anthropic hasn't approved shouldn't receive zero data retention (ZDR), and a vendor has to arrange its setup accordingly. For a vendor on Google Cloud, the relevant unit is the project, since ZDR can cover a whole one. On Claude Models on Google Cloud (Google managed), the vendor therefore leaves ZDR off for the project that carries unapproved customers' requests.